**The tools array in a Claude API request**

The `tools` array is the part of the request body that lists the functions Claude may ask to call. Each entry is a JSON schema with three parts: `name`, `description` and `input_schema`. Claude reads the description to decide whether to call the tool, and the input schema states which inputs the function takes. One entry looks like this:

```json
{
  "name": "lookup_building_code",
  "description": "Look up a specific building code section by its identifier. Returns the full text of that code section.",
  "input_schema": {
    "type": "object",
    "properties": {
      "section": {
        "type": "string",
        "description": "The building code section to look up"
      }
    },
    "required": ["section"]
  }
}
```